**Q: In the claude-quickstarts `openshell-policy/` demo, can I tag a session or agent with metadata so it picks up a different policy profile?**

No, and that is by design. A session's profile comes only from the operator's map of environments to profiles; metadata on the session or the agent never selects one. Add an entry with:

```
agentpolicy environment set env_... <profile>
```

An environment missing from the map is turned away, and the dispatcher, the process that polls for sessions, logs `no profile for environment env_...; refusing`. If you created your own self-hosted environment instead of using the demo's, also add `ANTHROPIC_ENVIRONMENT_ID=env_...` to `.env`, then map it, for example with `.venv/bin/agentpolicy environment set env_... hello`.